**Questions and answers on Chapter 2 of "Building effective AI agents"**

**What does the chapter cover?**
Chapter 2 of Anthropic's guide, titled "Common use cases and applications for AI agents," looks at real deployments of agents built on Claude. The areas are coding, data analysis, customer support and operations, legal work, marketing and, as a vertical spotlight, financial services. It aims to show patterns that inform strategic decisions and help organizations identify their highest-impact opportunities.

**How often does Intercom's Fin AI agent resolve support requests?**
According to the guide, the Claude-powered agent reaches resolution rates of up to 86% across over 25,000 customers. Before any customization, its average resolution rate is 51%.

**How does Thomson Reuters use Claude?**
It uses Claude in Amazon Bedrock to power CoCounsel, a platform for legal and tax professionals. CoCounsel draws on 3,000+ subject matter experts and over 150 years of authoritative content, and it handles complex contracts and tax documents with accuracy supported by expert validation.

**What does Inscribe's AI Fraud Analyst do?**
The Claude-powered analyst detects fraud in images and PDFs, runs KYC (know your customer) and KYB (know your business) checks to verify applicant details, surfaces risky transactions and produces auditable risk reports in about 90 seconds.

**Who benefits from Inscribe's approach, according to the guide?**
The guide says it enables financial institutions to extend access to people who are creditworthy but underserved, naming thin-file, unbanked and credit-invisible individuals.